**My overload handling checks for HTTP 529. Is that enough once I set `"stream": true`?**

*I've called the Claude API without streaming for ages, and `status == 529` has always been my signal for high load. I parse the server-sent events myself.*

No, you also need to look at the events. The Claude API might occasionally send an error inside the event stream, as an event named `error`. During periods of high usage, for example, you might receive an `overloaded_error`, which would normally correspond to HTTP 529 in a non-streaming request:

```sse
event: error
data: {"type": "error", "error": {"type": "overloaded_error", "message": "Overloaded"}}
```

The outer `type` is `error`, and the nested `error.type` names the specific kind. Overload is one example, so handle the `error` event generally. This applies to direct integrations: with an Anthropic SDK, your code gets an error while reading the stream instead of this event.